# Worked Example: An Express.js App with the Zoom Client View

A developer serves a Zoom Meeting SDK Web app from Express.js and wants virtual backgrounds, which require SharedArrayBuffer, JavaScript's shared-memory API. The steps below follow the SharedArrayBuffer guide in the partner-built Zoom plugin (anthropics/knowledge-work-plugins).

SharedArrayBuffer needs cross-origin isolation, so the developer first adds middleware that sets the COOP and COEP headers, short for `Cross-Origin-Opener-Policy` and `Cross-Origin-Embedder-Policy`:

```javascript
app.use((req, res, next) => {
  res.setHeader('Cross-Origin-Opener-Policy', 'same-origin');
  res.setHeader('Cross-Origin-Embedder-Policy', 'require-corp');
  next();
});
```

After the change, an image from another domain stops loading. The guide explains the reason: `require-corp` blocks third-party resources that lack CORS headers. Two fixes are offered. The COEP value can become `credentialless` instead of `require-corp`, or the external resource can carry a `crossorigin` attribute. The developer picks the second:

```html
<img src="https://example.com/image.jpg" crossorigin="anonymous">
```

Next come the checks that run before the Zoom SDK is initialized. A missing SharedArrayBuffer produces a notice that HD features will be limited and advice to enable the headers on the server, while a page without isolation produces its own message:

```javascript
if (typeof SharedArrayBuffer !== 'function') {
  console.warn('SharedArrayBuffer not available. HD features will be limited.');
  console.warn('Enable COOP/COEP headers on your server.');
}

if (!window.crossOriginIsolated) {
  console.warn('Page is not cross-origin isolated.');
}
```

Finally, the developer sometimes works in a development setup that sends no headers. In the Client View, the `disableCORP` option of `ZoomMtg.init` serves that case. The guide's pattern sets it to true only when the page is not isolated:

```javascript
ZoomMtg.init({
  disableCORP: !window.crossOriginIsolated,
  // ... other options
});
```